# Lab: Watch a Parent Span Wrap an Anthropic Python SDK Call

In this lab you print OpenTelemetry spans to your terminal, then place a Claude API call under a span of your own.

**Step 1: Set up console output.** `TracerProvider` is imported from `opentelemetry.sdk.trace`, while the processor and the exporter both come from `opentelemetry.sdk.trace.export`.

```python
from anthropic import Anthropic
from opentelemetry import trace
from opentelemetry.sdk.trace import TracerProvider
from opentelemetry.sdk.trace.export import ConsoleSpanExporter, SimpleSpanProcessor

provider = TracerProvider()
provider.add_span_processor(SimpleSpanProcessor(ConsoleSpanExporter()))
trace.set_tracer_provider(provider)
```

Leave this block at the top of the script. Registration must happen before the first call that should be traced.

**Step 2: Make one traced call.** Each span is printed to the console.

```python
client = Anthropic()
message = client.messages.create(
    model="claude-opus-5-6",
    max_tokens=1024,
    messages=[{"role": "user", "content": "Hello, Claude"}],
)
```

**Step 3: Add a parent.** Ask for a tracer, open a span with `start_as_current_span`, and indent the SDK call into the block. Session calls can be wrapped too. This example uses the beta sessions interface and needs a `session` that you already have.

```python
tracer = trace.get_tracer("my-service")

with tracer.start_as_current_span("summarize_issues"):
    client.beta.sessions.events.send(
        session.id,
        events=[{"type": "user.message", "content": [{"type": "text", "text": "Summarize the open issues"}]}],
    )
```

**Check your understanding.** Name the levels of the trace from step 3, innermost first. The answer is the Claude API span, then the SDK span that holds it, and finally your `summarize_issues` span, which holds the SDK span.